Marisol leads employee relations at a logistics firm. She is drafting notes on a dispute between two warehouse supervisors and wants Claude's help organizing them, but her usual team channel has forty people in it, most of whom should never read those names.

Claude Tag works in private channels, and that is where this job belongs. Work that only specific people should see, such as people matters, finance, legal work or a customer escalation with confidential detail, already lives in a private channel, and Claude keeps to the same boundary. Marisol opens the private channel that she shares with the HR group, adds Claude with `/invite @Claude` if it is not already a member, and makes her request there. Claude's replies are visible only to that channel's members, and what it learns is saved to that channel's notes alone.